**I read `managed_settings.sources` as "the policies in effect on this machine." Is that accurate?**

Not quite. In Claude Code's `claude_code.managed_settings_resolved` event (v2.1.274 or later), `managed_settings.sources` is an array of strings naming each managed source that delivers one or more policy keys, ordered from highest priority to lowest. It also includes sources whose keys have no effect because the `first-wins` behavior applies, so being listed doesn't mean being enforced.

Two kinds of source are missing from the array: one that holds only control keys, and one that Claude Code couldn't read. An empty array means no managed source delivered any policy key. Read it together with `managed_settings.source_behavior`, which reports `"first-wins"` or `"merge"`.